**Middle-click paste from Claude Code on Linux**

Text copied in Claude Code on Linux can be pasted with the middle mouse button because it goes to the PRIMARY selection as well as the clipboard. The copying relies on `wl-copy`, `xclip` or `xsel`, provided one is available. This behavior belongs to fullscreen mode and was introduced in release 2.1.161 on June 2, 2026.